**Q: Keep getting 409s when updating Confluence pages. Why?**

The likely cause is a missing version bump. In the Confluence Cloud API, every PUT to pages, blog posts, comments or properties must carry a `version.number` one greater than the version you read. The confluence-api skill's reference in Anthropic's claude-tag-plugins repository calls forgetting this the #1 source of `409 Conflict`.

Read the item first, note its version number, and add one. If the page you read was at version 4, the body for `PUT /api/v2/pages/{id}` includes:

```json
"version": {"number": 5}
```

The page update body also has a `message` field inside `version`.